**SDK spans and API spans in Anthropic's OpenTelemetry export: a comparison**

Anthropic announced OpenTelemetry export as a beta on October 14, 2026. It covers two kinds of activity, Messages API requests and Claude Managed Agents sessions, and sends spans for them to the customer's own tools. Spans are the individual records of work that make up a trace. With the export, API customers can follow those requests and sessions in their own observability platform, alongside their other systems.

The spans come from two places, compared here.

| | Claude SDK | The API itself |
|---|---|---|
| What produces the spans | The Claude SDK emits them | The Claude API |
| What applies | Available in Python, TypeScript, C#, Go, Java, PHP, and Ruby | Requires adding an OpenTelemetry destination in the Claude Console |
| Status at announcement | Part of the beta | Part of the beta |

The SDK route depends on programming language. A developer working in any of the seven listed languages, from Python and TypeScript through C#, Go, Java, PHP, and Ruby, is using a language in which the Claude SDK emits spans.

The API route is set up in the Claude Console. A user who wants spans from the API itself, as opposed to spans from the SDK, adds a destination there, and the Console's OpenTelemetry page provides an "Add destination" button.